**Q: I only contribute to an MCP SDK, never the spec. Does the AI policy apply to me?**

It does. The Model Context Protocol (MCP) AI Contribution Policy is not limited to the specification. Its scope is every repository in the `modelcontextprotocol` organization on GitHub (github.com/modelcontextprotocol), and that includes the specification, the SDKs, the reference servers and the tooling. A pull request to an SDK repository in that organization therefore carries the same obligation: disclose any AI assistance and its extent, unless the change is trivial, like a spacing or typo fix. The prohibitions, such as the one on AI-generated comments in issues and pull requests, apply there too.